**Isn't conftest.py the earliest hook pytest gives me?**

*I've always put global test setup there. I'm about to mock Claude calls with `respx` or `pytest-httpx` and planned to do the same.*

For this job it loads too late. The Anthropic Python SDK uses `httpx2`, a fork of `httpx`, and these mocking tools patch `httpx`. They see SDK requests only once `httpx2.alias_httpx()` has run, which must happen before anything imports `httpx`. Under `pytest`, the `respx` and `pytest-httpx` plugins import `httpx` before a call in `conftest.py` executes.

Put the call in a module of your own, named whatever you like:

```python
# early_alias.py
import httpx2

httpx2.alias_httpx()
```

Then have `pytest` load that module first with `-p`:

```bash
python -m pytest -p early_alias
```